**The `mcp-server-dev` plugin**

`mcp-server-dev` is a plugin that holds a reference set of agent skills for Model Context Protocol (MCP) development. Agent skills are portable instruction sets that give AI coding assistants domain knowledge. The plugin lives in the `anthropics/claude-plugins-official` repository on GitHub and provides three skills that compose with one another: `build-mcp-server`, `build-mcp-app` and `build-mcpb`.